A user asks Claude for a quarterly business review, and the line "Reading QBR skill" appears in Claude's thinking. The resulting deck already uses the user's brand guidelines and the structure they prefer, although none of that was typed into the chat. This is the Skills feature at work: a skill is a saved approach to a task, and this user had built one for QBRs earlier. Mentioning a task connected to the name or purpose of that skill was enough for Claude to recognize it and load it.